Late in a refactoring job, Bea hits her usage cap in Claude Desktop's Code tab. Her workaround has been a phone alarm: when it rings, she goes back to her desk and pushes the next instruction through by hand.

She can drop the alarm. Since v1.46388.1 (2026-09-04), Code messages sent while the 5-hour usage limit is reached have waited above the composer instead of failing. Claude Desktop v1.49585.0 (2026-09-08) added automatic sending for these held messages, so they were sent when the limit reset. Bea types her next instruction after hitting the 5-hour limit and leaves it held. If she changes her mind in the meantime, she can still edit the message, cancel it, or send it early.